`toolUseId(...)` and `result(...)` set the two pieces of data in a Claude Managed Agents tool confirmation built with the Anthropic Java SDK (beta). `toolUseId` takes the ID of the paused tool call, and `result` takes the verdict, `Result.ALLOW` or `Result.DENY`. The finished params object is added to `EventSendParams` with `addEvent` and posted to the session. Here `allow` is a boolean holding the application's decision.

```java
var confirmation = BetaManagedAgentsUserToolConfirmationEventParams.builder()
    .toolUseId(toolUseId)
    .result(allow
        ? BetaManagedAgentsUserToolConfirmationEventParams.Result.ALLOW
        : BetaManagedAgentsUserToolConfirmationEventParams.Result.DENY)
    .build();
client.beta().sessions().events().send(session.id(),
    EventSendParams.builder().addEvent(confirmation).build());
```